**I heard the Dx Devextreme plugin is really just a DataGrid helper. Is that all it does?**

No, DataGrid is only one of fourteen subjects. The Dx Devextreme plugin, made by DevExpress for the Claude marketplace, provides DevExtreme skills for App Setup, DataGrid, Scheduler, Form, Chat, Button, SelectBox, DateBox, CheckBox, NumberBox, TextBox, TextArea, DataSource and Theming. Three of those deal with something other than a single component: App Setup gets DevExtreme into a project, DataSource covers the data layer, and Theming is its own subject. A developer working on a Scheduler, a Form or a TextArea is therefore covered by the plugin just as a DataGrid user is.